**Q: I found two Compliance API mint events with an identical `mint_jti`. Did the Claude Code agent proxy issue two tokens?**

No. Each non-empty `mint_jti` belongs to at most one issued token. The value is a bare UUID identifying the mint attempt.

The pair is normal. One mint through the Claude Tag mint broker produces two `ccr_agent_proxy_anthropic_oidc_token_minted` events in `GET /v1/compliance/activities`: the broker's own report and the agent proxy's record. Both carry the same `mint_jti`, which lets you link them.

For mints that did not travel through the broker, `mint_jti` is empty. Skip empty values when grouping, or unrelated mints will be lumped together.